**Q: So I deleted a chat in my work Claude account, figuring whatever Claude picked up from it would vanish too. Did it? And how are those memories stored, anyway?**

Deleting the chat didn't remove them. In Claude Team and Enterprise organizations, memory entries generated from a conversation remain after the conversation is deleted, and that holds when the deletion happens under a retention period as well.

You can delete individual memories yourself as long as memory is on. In the new memory experience, open Settings > Your Claude and select "Manage" next to Your memory (or open Settings > Memory in the older Settings layout), choose a topic, and select "Delete". As for storage, memory entries are stored with encryption at rest.